`tool_reference` is one form of the `tool` field in a `tool_addition` block, the Claude beta Messages API directive that makes a tool available mid-conversation. It names a single tool by the name the model uses to call it, either one declared in `tools` or one defined by an earlier `tool_addition` block (the latter under the `inline-tools-2026-09-15` beta). Its `name` must match `^[a-zA-Z0-9_-]{1,128}$`. The composed `{server}_{name}` form that the server assigns to MCP-resolved tools is not accepted, so those tools need `mcp_tool_reference` or `mcp_toolset_reference`.

```json
{
  "type": "tool_addition",
  "tool": {"type": "tool_reference", "name": "get_weather"}
}
```